Missing context is a risk whenever Claude receives selected pieces of a document instead of the full text. The pieces picked as relevant may hold only part of what is needed to answer a question, while the remainder sits in text that never reached the prompt. Developers building on the Claude API meet this challenge when they use Retrieval Augmented Generation (RAG), where only chosen chunks are sent.